**How many different ways are there to get Claude to reason before it answers, and which should a new project pick?**

The Claude Messages API has two mechanisms, and thinking can help Claude with very hard tasks. With adaptive thinking, `thinking: {"type": "adaptive"}`, Claude determines when to think and how much. Manual extended thinking, `thinking: {"type": "enabled", "budget_tokens": N}`, is the legacy mechanism, in which the request names a token budget.

A project on Claude 4.7 or a later model, such as Claude Opus 5.6, uses adaptive thinking. Those models don't support the manual form: `type: enabled` with a `budget_tokens` value comes back as a 400 error. The manual form remains on some earlier models, such as Claude Sonnet 4.6 and Claude Haiku 4.5.